**Sandbox options for Claude Managed Agents via a Google Cloud project**

Cloud sandboxes and self-hosted sandboxes are both available, in beta, for Claude Managed Agents on Claude Models on Google Cloud (Anthropic managed). That offering is the Claude API run by Anthropic, with access and billing handled by Google Cloud, and its Claude Managed Agents support includes sessions. Self-hosted sandboxes come with a caveat: the offering's list of unsupported features has entries on memory stores and on workers, and those entries should be read before planning a self-hosted setup.